Grace approved her company's settings in Claude Code under her own login, yet the release script she runs as a separate `deploy` user still stops, saying that the organization's managed settings need approval.

The approval went to a different place. Claude Code keeps the approval of server-managed settings, and the approved settings, in the configuration directory. The usual fix for "Your organization's managed settings need your approval" is to run `claude` in a terminal, approve the settings if the security approval dialog appears, and rerun the command that stopped. If that command ran as another user or with `CLAUDE_CONFIG_DIR` set, `claude` must be run the same way so that both use the same directory. Grace opens a terminal as `deploy`, sets the same `CLAUDE_CONFIG_DIR` if the script uses one, runs `claude`, approves, and reruns the script.